**I'm writing my own thin HTTP client for Managed Agents. Which Anthropic-specific headers does the List Deployments call accept?**

The Claude API's `GET /v1/deployments` endpoint, in the Managed Agents beta, defines three headers, and each one is marked optional:

- `anthropic-version`, a string.
- `anthropic-beta`, an array of beta names.
- `anthropic-workspace-id`, a string.

In Anthropic's example requests, `anthropic-version` is set to `2026-10-21` and `anthropic-beta` to `managed-agents-2026-04-01`. The `anthropic-workspace-id` header shows up in the example for Claude Platform on AWS, where its value is `$ANTHROPIC_AWS_WORKSPACE_ID`. Your client should let callers set all three.